Personalized memo guidance, policy answers and status updates are what employees are promised by one finance integration in the Claude marketplace. For the finance side of the company, the same entry states that "Finance monitors compliance and runs powerful queries." Both sets of claims come from the listing for Brex, which presents them as the result of connecting Brex to Claude to automate a company's finances.